Context compaction, or saving context to external files as Claude Code does, lets an agent harness continue past a full context window. Current Claude models (Claude 4.6 and later, Claude Haiku 4.5) might still try to wind down near the limit if the prompt never mentions this. Consider telling Claude directly:

```text
Your context window will be automatically compacted as it approaches its limit, allowing
you to continue working indefinitely from where you left off. Therefore, do not stop
tasks early due to token budget concerns. As you approach your token budget limit, save
your current progress and state to memory before the context window refreshes.
```